To deploy Claude for Microsoft 365 (early access in Claude for Government), an administrator first needs the XML manifest that points Office to the add-in. It is saved from a browser, and the saved copy is then inspected: its `SourceLocation` line should name the agency's Claude for Government host. A line that doesn't name that host is a reason to contact the Anthropic representative, who can also say what the host is. The host serves the file at a fixed path:

```text
https://<claude-for-government-host>/office/manifest-fedstart.xml
```